When one memory inside a Claude Managed Agents memory store changes, Anthropic sends nothing to your webhook endpoint. Neither memories nor memory versions have any webhook event, so the supported way to follow those changes is polling the memory-versions endpoints. A handler branch written to catch such edits would never run, because the `data.type` value it would need, `memory_store.updated`, is deliberately absent from the webhook event list. Only the store's creation, archival and deletion are reported by webhook.